**I've always treated 429 as "wait and it'll pass." Any reason not to loop until the Claude API lets me through?**

Yes: one kind of 429 doesn't pass by waiting out a backoff. When your organization reaches its usage tier's monthly spend cap, the Claude API returns a 429 `rate_limit_error`, the same status and type as an ordinary rate limit. That response carries no `retry-after` header, and requests keep failing until access resumes. Retrying doesn't clear it.

Put a limit on how many times you retry after a 429. On the Messages API you can recognize the spend cap by the code `enforced_spend_limit_reached` in `error.details.error_code`. APIs such as Claude Managed Agents don't send that code, so there the retry limit is what stops the loop.